Suppose a code review conversation on the Claude API has finished one round, and the C# program now wants type annotations included from here on. Both requests below send an identical `System` string. The change arrives through the message list, where the follow-up user message is trailed by a `SystemMessageParam`, the Claude C# SDK's entry for a mid-conversation system message.

```csharp
List<MessageParam> messages = [new UserMessageParam { Content = "Review process() in utils.py." }];
var first = await client.Messages.Create(new MessageCreateParams
{
    Model = "claude-opus-5-6", MaxTokens = 1024, System = "You are a code reviewer.", Messages = messages,
});

messages.Add(new AssistantMessageParam { Content = first.Content.Select(b => new ContentBlockParam(b.Json)).ToList() });
messages.Add(new UserMessageParam { Content = "Now review the calling code." });
messages.Add(new SystemMessageParam { Content = "From now on, include type annotations." });

var second = await client.Messages.Create(new MessageCreateParams
{
    Model = "claude-opus-5-6", MaxTokens = 1024, System = "You are a code reviewer.", Messages = messages,
});
```